To keep its history tidy, a wine-pairing research bot overwrites the previous unfinished reply each time a newer one arrives. Jobs that stop once complete fine, while jobs that stop two or more times sometimes get rejected.

Those unfinished replies are Claude API responses with `stop_reason: "pause_turn"`, returned when the server-side loop for tools like web search or code execution reaches its iteration limit. Each of them has to stay in `messages`. A later response can open with the result of a tool call that was made in an earlier one, and the API returns a 400 if that tool call is missing.

In Python, the fix is to append instead of replace:

```python
# wrong: drops the earlier paused response
messages[-1] = {"role": "assistant", "content": response.content}

# right: keeps every paused response, unchanged
messages.append({"role": "assistant", "content": response.content})
```